AppFolio Realm-X, as its Claude marketplace listing describes it, gives Claude "more than just API access" to AppFolio. The listing says that through the connector Claude can talk agent-to-agent with Realm-X. It adds that Claude can handle multi-step processes from prompt to completion, meaning from the user's request through to the finished result.